**We want to email the owner "budget reached" every time a workflow run goes idle. Reasonable?**

That email would sometimes be wrong. In Claude Managed Agents (beta), `idle` is the name of the state for a paused dynamic workflow run, and `workflow_run.status_idle` identifies the run by `workflow_run_id` without saying why it paused. Reaching the session budget is one example of a cause, but the event alone can't tell you whether the budget or something else is responsible.

If the notice is triggered by this event only, word it neutrally, such as "run paused". Note too that a pause after an interrupt might not send the event at all, so it is not a complete record of pauses either.